`.autoPager()` is called on the result of `client.beta().agents().versions().list(agent.id())` in the Java SDK so that a for-each loop can go through all versions of a Claude Managed Agents agent. The `list` call, part of the beta namespace, takes the agent ID and provides the version history. That history grows whenever an update changes the agent, since each such update creates a new version.

```java
for (var version : client.beta().agents().versions().list(agent.id()).autoPager()) {
    System.out.println("Version " + version.version() + ": " + version.updatedAt());
}
```